**Finding out which run a thread belongs to**

To group threads under their workflow run in the Claude Managed Agents beta, note the `workflow_run_id` on each `session.thread_created` event. The threads whose creation event had a given run's ID are that run's threads, where the agents started by the workflow program do their work. Their status events show up on the session's event stream alongside the run events. The field that says which thread each one came from is `session_thread_id` (`SessionThreadID` in Go and C#, `sessionThreadID` in PHP, `sessionThreadId` in Java).